CMEK coverage is set per product. Under customer-managed encryption keys (CMEK), Anthropic encrypts certain data at rest with a key the customer holds, and the Claude product in use decides what that key encrypts and what remains under Anthropic's key. The product likewise determines which features turn off or change. Claude Platform and Claude Enterprise each have a separate coverage page where a feature can be looked up.